**Q: We've had a Claude Agent Skill in use for a while. What's a sound routine for improving it?**

Repeat an observe-refine-test cycle with two Claude instances: one that uses the Skill for real work, and one that helps you refine it.

1. Give the Skill-loaded instance actual tasks rather than test scenarios.
2. Note where it struggles, succeeds or makes unexpected choices.
3. Share the current `SKILL.md` (the Skill's main instruction file) with the authoring instance, and describe what you observed.
4. Review its recommendations and update the Skill with its refinements.
5. Test again with the Skill-loaded instance on similar requests.

Continue the cycle as new scenarios come up. Each round improves the Skill based on real agent behavior instead of assumptions.